Grouping the Claude option with the rest of an app's ways to sign in is the layout Anthropic asks for. Since that option shows Claude's name and logo, the developer also checks https://www.anthropic.com/legal/linked-identity-terms, where the Linked Identity Terms describe the permitted use of both. The control in question is the Claude sign-in button, offered through the beta of Claude Platform OAuth, which is prerelease software and may not be ready for production.